**Q: My teammate and I both use the console on our self-hosted Claude Managed Agents server. Our admin paused an agent last week, and I figured anyone on the team could start it again. Why can't I?**

Resuming that agent is limited to administrators. On a self-hosted Managed Agents server, an agent paused by an administrator, or paused by risk detection (the feature that reviews agent sessions and flags risky ones), can be resumed only by an administrator. Ask one of them to do it.

If risk detection caused the pause, the agent may not stay running. While it still meets the rule for pausing agents automatically, the next check can pause it again.